The Anry plugin from Flowganise Pty Ltd, listed in the Claude marketplace, does more than connect Claude to a business's website and ads. Its listing says it also covers two questions of visibility: what AI assistants answer about the business, and how the business is found on Google. For these, the listing says the plugin comes "with the playbooks Anry's own analysts reason from."